**Why the run record does not show that the agent finished**

Dmitri builds automation for a property management company. He started an agent deployment through the Claude API, looked through the response for a sign that the agent had completed its work, and found nothing of the kind. He suspects a bug in his parsing.

His parsing is fine. The beta Run Deployment Now endpoint, `POST /v1/deployments/{deployment_id}/run`, returns a `BetaManagedAgentsDeploymentRun` object, and that object has a narrow job. It records whether creating a session for the execution succeeded or failed. It does no session lifecycle tracking, so it cannot tell him how the session progressed or ended.

Dmitri should read this persistent, append-only record as the answer to one question: was the session created? Anthropic's example response includes a `session_id` field and an `error` field with a `message` and a `type`.